**`effort` as the main control over reasoning spend**

The Claude API's `effort` parameter sets how many thinking and tool-use tokens a model spends on a problem. It matters most on those Claude models where thinking cannot be turned off at all. With no off switch available, `effort` becomes the main control over reasoning spend on such a model, and lowering it is how a developer reduces the tokens that go to thinking.